**How do I keep the Claude for commerce merchant agent from suggesting an absurd discount or an enormous restock?**

The blueprint uses guardrails, which are limits set for the store. Examples include the maximum price move, promotion depth, restock size, campaign budget, and protected fields. The merchant agent's price and promotion recommendations stay inside them, and each comes with a margin preview for the operator.

Guardrails are checked at two moments. The first check runs when the change is staged, which is when the agent's proposal is recorded for review. The second runs when the change is applied. Between those two checks, a person has to approve the change outside the conversation; an approval typed in chat has no effect.